**Validation rules for `requestState`**

`requestState`, the opaque server-encoded string that a client echoes on retry in the Model Context Protocol (MCP) Multi Round-Trip Requests (MRTR) pattern, MUST be treated by servers as attacker-controlled input. Specification version 2026-07-28 adds conditional duties. If the value influences authorization, resource access, or business logic, servers MUST protect its integrity, for example with HMAC or AEAD, and MUST reject state that fails verification. A server MAY omit integrity protection only when tampering can cause nothing worse than request failure.